**Worst case if I tweak the system prompt between turns is a higher bill, correct?**

*Experienced with Claude prompt caching. We pass thinking blocks back on every call and occasionally rewrite the prompt.*

Not on Claude models with preserved thinking. There, a request that sends thinking blocks back can get a 400 error if the tools, the system prompt or an earlier message were edited, so the call may fail outright instead of merely missing the cache.

Leave those parts as first sent. On a model that supports mid-conversation system messages (Claude Sonnet 5 does not), append a `{"role": "system"}` message with the new instruction as its text. Tool changes go in a `tool_addition` block, which needs the `inline-tools-2026-09-15` beta header and a platform that accepts it, and can still cause a cache miss.